A translation agency tries to make a small edit to its long-running terminology agent, and the update isn't accepted. The edit has nothing to do with tools. The agent's only unusual trait is an operation that someone once named `ant__glossary_lookup`.

That name is the cause. In Claude Managed Agents (beta), new custom tools (operations that your own code runs) can't use the `ant__` prefix, though an existing tool might still carry it. An agent with such a tool accepts an update only when the update sends `tools` (`Tools` in C# and Go) and that name is absent from the list.

The agency has two ways forward in its next update. It can send `tools` with the tool renamed, for example to `glossary_lookup`, or send `tools` with the tool removed. Until then, new sessions on this agent are refused with a 400 error.